**After making my tool strict, the argument preview stopped filling in gradually. Expected?**

*My UI renders Claude's tool arguments as they stream. For the strict tool, it sits empty and then shows everything in one go.*

That can happen. In a Claude Messages API stream, the input of a strict tool call might arrive all at once at the end of the call, rather than spread across its duration. It is a possibility and not a guarantee, so build the preview to cope with both gradual and sudden delivery. The `tool_use` block can also remain open with no `content_block_stop` event, in which case no other block follows it. Whatever the preview shows, run the tool only when the stop reason is `tool_use`.